**How to prepare a Claude Enterprise organization before Standard and Premium seats become usage-based seats**

Complete these steps before Anthropic converts your seats to the single Claude Enterprise usage-based seat.

1. **Configure role-based access controls (RBAC).** Seat tiers stop controlling which tools users can reach, and RBAC takes over that job. If specific users must be kept out of tools like Claude Code or Cowork, set up those policies before migrating.

2. **Check the org-level spend limit.** A limit that your organization set on usage credits stays in place, but after migration it applies to all consumption. Consider raising it, especially if the cap is low, because every user loses access when it is hit.

3. **Review the other limits.** Open Organization settings → Usage, go through the entries under Spend limits by user, and raise any that won't cover that person's full usage. Review group spend limits at the same time, since they also persist and apply to all usage. If you have set a spend limit for the usage-based seat type, check it too.

4. **If you use SCIM provisioning, audit your identity provider (IdP).** Confirm that all of your Claude Enterprise users are listed there, because the IdP is the source of truth for user accounts once SCIM is enabled. Claude accounts are associated with user emails, so a person whose email has changed in the IdP could lose Claude access.

5. **If you use SCIM, complete the group table.** Go to Organization settings → Organization and access → User provisioning → SCIM directory sync and make sure that every group needing seats under the new consumption model appears in the Enable group mapping table.